An agent in Claude Managed Agents that is being switched to `claude-fable-5-2` or `claude-mythos-5-2` may carry a fast mode setting from its previous model. That setting should not survive the switch, even though both models offer fast mode in Messages API requests. The same cleanup applies whenever the target model is missing from Anthropic's "Availability of fast mode" list. In both situations, the item to take out is `speed: "fast"`.